`result.custom_id` on a Claude Message Batch result repeats the `custom_id` given to the request that produced it. Anthropic's Python SDK example uses that value as the key of a `results` dict and the answer text as the value. For printing, it loops over `sorted(results.items())`, which orders the outputs by ID.

```python
results = {}
for result in client.messages.batches.results(batch.id):
    if result.result.type == "succeeded":
        msg = result.result.message
        results[result.custom_id] = next((b.text for b in msg.content if b.type == "text"), "")

for custom_id, classification in sorted(results.items()):
    print(f"{custom_id}: {classification}")
```